How many configurations need covering when a 3D-printing troubleshooting assistant routes its chats among several Claude models? Its QA engineer is drawing up a grid and wants to know where the Claude API's handling of replayed `thinking` blocks (reasoning from earlier turns, sent back with the history) has actually been observed.

One axis is `prefix_mismatch_behavior`, which concerns history that was edited before a replayed block. It has two modes, `"error"` and `"drop_block"`. The other axis is the model. Switching behavior for preserved thinking was observed on the Claude API in both modes with four models:

- `claude-opus-5`
- `claude-opus-5-5`
- `claude-fable-5`
- `claude-fable-5-1`

As of 2026-09-03, a switch returns 200 in either mode, so the grid expects success for upgrades, downgrades and round trips alike. For which model reads which model's blocks, Anthropic's Preserved thinking page has the list.